A site reliability engineer at a travel-booking company is tidying how a Go service handles failed Claude calls. He began writing his own structs for each kind of failure, then searched the `anthropic` package for ready-made ones.

The Anthropic Go SDK (anthropic-sdk-go) defines them in its `shared` package. The general response types are `shared.ErrorResponse`, `shared.ErrorObjectUnion` and `shared.ErrorType`, the last of which is also a params type. Nine error objects sit beside them: `APIErrorObject`, `AuthenticationErrorObject`, `BillingErrorObject`, `GatewayTimeoutErrorObject`, `InvalidRequestErrorObject`, `NotFoundErrorObject`, `OverloadedErrorObject`, `PermissionErrorObject` and `RateLimitErrorObject`. One related type lives elsewhere: `ErrorCode` belongs to the `anthropic` package, so code that names both kinds uses both package prefixes.

```go
var resp shared.ErrorResponse
var rateLimit shared.RateLimitErrorObject
var code anthropic.ErrorCode
```